A head of engineering enablement is drafting a rollout plan and needs a reference point for how far a big company intended to spread an AI model across its developers. Delivery Hero offers one. The company, which operates in about 65 countries, had over 4,000 engineers, and its stated goal was to deploy Claude to approximately 50% of them. The Claude customer story presents this figure as a target, not a result. The story mentions it alongside a planned Claude-based tool stack tailored to Delivery Hero's internal infrastructure, which a dedicated team under Rodrigue Schäfer, Vice President of Platform, would provide. For comparison, only about 15% of the company's engineers were using Herogen, its autonomous software delivery agent, at that point.